Can a Claude Platform tool accept uploaded files and also reuse a container? Yes: both capabilities are supported by the Code Execution tool. A team that plans to hand over files and keep working in the same container would look to that tool, then cover its remaining topics, which are tool setup and response handling.